**Q: As a security engineer, I'm curious whether JetBrains really uses Claude Fable 5 to hunt for flaws in its own products, and whether the model gets in the way.**

Security is one of JetBrains's biggest uses of Claude Fable 5, CTO Vladislav Tankov said in Anthropic's August 13, 2026 interview. JetBrains runs white-box testing, which is testing with access to a system's internals, against its own products to find vulnerabilities. Tankov said the model "supports our work rather than blocking." He added that the security team is preparing for people outside the company to run Claude Fable 5, or similar-class models, to probe all JetBrains products for vulnerabilities. Being prepared is important, he said, because JetBrains serves large enterprises in regulated industries.